**Q: I'm a regular member of our company's Claude Team plan. We pay month to month, and finance would like to pay yearly. Is that possible, and can I set it up myself?**

A Claude Team plan on a monthly subscription can be moved to annual billing, but the switch is made by an Owner or Primary Owner of the plan. If you hold neither of those roles, pass the request to someone on your Team plan who does. That person can start the change from the Billing settings or from the /upgrade page, review the total cost on the confirmation screen, and then click "Confirm subscription" to complete it.